**document-recommendation-suitability**

`document-recommendation-suitability` is one of the skills in the Wealthbox plugin for Claude, a set of advisor workflows for Wealthbox CRM. It draws on two inputs, interaction evidence and current financial data, and combines them into a complete record. That record covers five things: the client context, the recommendation, the targeted risk, the supporting rationale and the resulting work.